The stakeholder-update skill, part of Anthropic's product-management plugin in the knowledge-work-plugins GitHub repository, gives advice on Architecture Decision Records (ADRs), the documents that preserve important decisions for future reference. It says to write an ADR close to when the decision is made, not weeks later. Each record should include who was involved in the decision and who made the final call. The skill also asks for generous context, on the grounds that future readers will not have today's context.